Ten minutes into a long test run, a QA agent already has one failure in its logs, and the developer wants Claude to see it before the run ends. The current workaround pastes log lines into a fake user message.

Async tools on the Claude Messages API cover this, with no beta header of their own. The application first answers the slow call with a `status: "running"` result. A later `tool_result` for the same `tool_use_id` can also be a running result, which sends output while the work continues:

```json
{
  "type": "tool_result",
  "tool_use_id": "toolu_01",
  "content": "Job 12: 120 of 228 tests done so far. FAILED test_login",
  "status": "running"
}
```

The call remains open, and a final result follows when the tests end. Two results for one call need a response from Claude between them, and each update costs a request and a response.